**Q: Quick check: an Instagram story and a Reels cover get the same image size in the canva-creator skill, yes?**

Yes. The format guidance in the canva-creator skill, from Anthropic's small-business plugin, groups them together at 1080×1920. Its Canva API reference gives export settings for four channels, and the file type is `png` for all of them.

- Instagram feed: 1080×1080 (square)
- Instagram story or Reels cover: 1080×1920
- Facebook feed: 1200×630
- Email header: 600×200

Only the dimensions change from channel to channel. An Instagram feed post is the one square format, so it needs different dimensions from a story, and a Facebook feed image differs from both Instagram sizes.